Wei, a philosophy major, knows of only two outcomes for his degree, teaching and law school, and his searches keep returning the same lists.

The information gathering stage of the career exploration exercise in Claude Academy's "AI in career planning" lesson (AI Fluency for Students course) widens the search. It suggests asking Claude or another AI to help research five things:

- careers that use skills similar to your major but in different ways
- emerging roles in your field of interest over the next 5-10 years
- real salary progressions and job market demand in your target locations
- day-to-day realities of the roles you are considering
- multiple paths people have taken to reach positions you find interesting

Wei might start with the first item, asking which careers apply a philosophy major's skills differently. The AI supplies the information here, while judging what fits him depends on his own self-knowledge and values.